**MCP server prompts and tasks users can already do**

MCP server prompts are pre-built instructions that a server offers to its clients, and they are useful even for work a user could request unaided. Because the server authors develop and test them carefully, they deliver more consistent and higher-quality results. Consider a user who types "convert report.pdf to markdown" to Claude. That request works fine, but a thoroughly tested prompt with specific instructions about formatting, structure and output requirements would probably do much better.